Anthropic's beta header `managed-agents-2026-04-01` is mandatory for Claude Managed Agents, the hosted surface where Anthropic manages stateful agents and runs their tools. When you work through an Anthropic SDK, the header is attached for you on every call in these four groups:

- `client.beta.agents.*`
- `client.beta.environments.*`
- `client.beta.sessions.*`
- `client.beta.vaults.*`

Code that uses those calls therefore has no need to add the value manually.